Connectors are integrations between Claude and tools such as Google Drive, Notion or Confluence. They let Claude read from those platforms and write to them directly. In Claude for PowerPoint, the add-in for working with Claude inside a deck, connectors are one way to bring outside context into a presentation; uploading files with the plus button is another.